**Q: I review changes for our team. A pull request adds one plugin ID to a Claude Tag Bundle. How seriously should I look at it?**

Review it as a change that runs code. A Claude Tag Bundle gives Claude tools in the Slack channels and workspaces it's attached to, and it can load plugins into Claude's sessions there. Plugins bring components such as skills, hooks, and MCP servers. Once a plugin is added, its hooks and MCP servers run in the sessions that use that Bundle.

So look at what the plugin contains and where the Bundle is attached, beyond the one-line ID. With the Claude Tag API (beta, Claude Enterprise organizations only), the `write:claude_tag` scope alone is enough to add a plugin, so limit who holds a key with it.